Harness Loop, a plugin in the Claude plugin marketplace that gives AI coding agents a five-stage process, is made by Thinh Le. Its marketplace entry shows the developer tier as Verified. According to the marketplace, plugins in that tier come from developers whose identity Anthropic has verified, so the label describes a check on who the developer is.